**Q: If I turn on threshold compaction and don't pick a number, when does it kick in? And how low can I set it?**

For compaction at a token threshold on the Messages API, which summarizes the conversation once the prompt reaches a set size, the default trigger is 150,000 tokens. The minimum you can set is 50,000 tokens. These are the values as tested on Claude Haiku 5.5, where Anthropic ran sessions at the default, at 90,000, and at the 50,000 floor. On that model the choice affects your bill, because prompts over 100,000 tokens fall under long context prices and the default trigger sits above that line.